A museum's digitization assistant on `claude-sonnet-5-5` builds its tool list fresh for every request from whichever scanners are online. A box of letters takes minutes to scan, and the curator wants to keep chatting with Claude meanwhile.

Async tools on the Messages API fit. The application answers the call at once with a running result, a `tool_result` block whose `status` is `"running"`, and sends the outcome later:

```json
{ "type": "tool_result", "tool_use_id": "toolu_01", "content": "Scan started.", "status": "running" }
```

The changing tool list is the risk. A call can be async only when its tool is a custom tool that the request defines. If `scan_box` has dropped out of `tools`, its call can't be async. The developer should keep `scan_box` in `tools`, along with the wait tool entry `{ "type": "wait_20261101", "name": "wait" }`, which any request containing a running result must have.